**Does `access_type` on a user profile matter for billing? I assumed it was just a label.**

It matters if Anthropic has limited your organization to billing customers. Under that limit, in Claude Platform OAuth linked billing (beta), a Claude API request for a user profile whose `access_type` isn't `passthrough` is refused with 403 `linked_billing_required`.

Update the profile with this value:

```json
"access_type": "passthrough"
```

The change can take about 10 minutes to take effect, so a request sent right after the update can still be refused. This is the third cause to check for that code. First confirm that the request bills a customer, then that the profile isn't linked to the organization that owns your app, a link that works only while the app's status is **Testing**.